**Q: Newbie question. A Claude API call returned 429 and I'd like to know how close to the ceiling I am. Where would that show up?**

Look at the response headers. Two name patterns answer your question:

- `anthropic-ratelimit-*-limit` headers carry your limits.
- `anthropic-ratelimit-*-remaining` headers carry the quota you have left.

The `*` is a wildcard, so these are patterns that match header names and not literal names to look up. Print every header that starts with `anthropic-ratelimit-` and compare each `-limit` value with its `-remaining` partner. While you're there, read `retry-after`, which gives the number of seconds to wait before retrying. That header is missing when the 429 comes from the usage tier's monthly spend cap, and then retries fail until access resumes.